**Who supplies a tool's result in Claude Managed Agents**

An agent in a Claude Managed Agents session can call three kinds of tools, and the event stream names each kind separately. The namespace of the result event shows where the result comes from.

| Tool kind | Call event | Result event |
| --- | --- | --- |
| Built-in (`agent_toolset_20260401`) | `agent.tool_use` | `agent.tool_result` |
| MCP | `agent.mcp_tool_use` | `agent.mcp_tool_result` |
| Custom | `agent.custom_tool_use` | `user.custom_tool_result` |

Results in the first two rows are `agent.*` events, which the client receives. The third is a `user.*` event, which the client sends after running the tool itself.

Permission decisions travel with the call. On `agent.tool_use` and `agent.mcp_tool_use`, the field `evaluated_permission` holds one of three values: `allow`, `ask` or `deny`. An `evaluation` field usually accompanies it, so a parser should tolerate its absence.

A custom tool call carries `evaluated_permission` as well, and there it governs the client's own behavior. The arrival of `agent.custom_tool_use` is not in itself an instruction to execute. The client reads the event's `evaluated_permission` first, to see whether it should run the call and send `user.custom_tool_result`.

Timing matters too. A session blocked on a custom tool result normally announces the wait with `session.status_idle`, which tempts developers to do all tool work in their idle handler. That design breaks with async tools, where a call can be waiting on the client although no idle event has been emitted. A client that uses async tools needs to watch the tool call events themselves.